**`deny` and `is_error`: the two ways to cancel a waiting call**

`deny` and `is_error` cancel tool calls that threads of a workflow run (an agent-written, multi-agent program executing on the server) might still have waiting on your client after a `user.interrupt` in Claude Managed Agents (beta). Every waiting call needs an answer. Deny a call that asks for confirmation. For a custom tool call that was allowed, return a result with `is_error` set to `true` and a reason in `content`. Denying the call in `event` with the Python SDK:

```python
client.beta.sessions.events.send(
    session_id,
    events=[
        {
            "type": "user.tool_confirmation",
            "tool_use_id": event.id,
            "result": "deny",
        },
    ],
)
```